Atlassian Teamwork Graph CLI is meant for Claude Code in the terminal or on the desktop, where it serves as Atlassian's interface to Jira issues, Confluence pages and Bitbucket pull requests. Its Claude marketplace listing carries a note for a third setting: anyone using Claude Code in the browser should install the Atlassian Rovo MCP plugin instead.